A consultant moves a client's dashboards from a staging Grafana instance to production, and her automation script stops finding them, because it looked each one up by number. The grafana-api skill's reference (grafana plugin, `anthropics/claude-tag-plugins`) explains why. Newer Grafana endpoints use string UIDs and older ones use numeric IDs. UIDs survive dashboard export and import across instances, and numeric IDs don't. The reference says to prefer UIDs and, where both exist (dashboards, folders, datasources), to use the `uid/` path:

```
GET /api/dashboards/uid/{uid}
GET /api/datasources/uid/{uid}
```

While revising the script she should also check its timestamps, because time units are not uniform across Grafana's API. Annotations use millisecond epoch, alert state history uses unix seconds, and silences use RFC-3339.